**So I've got this 400-page PDF, and I remember a ceiling of 100 pages per request to Claude. Do I really have to chop it into four pieces?**

The 100 figure is the old limit for requests that use the 1M token context window. On March 13, 2026, the media limit for such requests rose from 100 to 600 images or PDF pages per request. A 400-page PDF is under that count.

The higher limit is tied to using the 1M token context window. Claude Opus 4.6 and Claude Sonnet 4.6 support that window at standard pricing with no beta header, as of the same date.